**Briefing: editor, web, Slack and Remote Control changes in the Claude Code 2.1.281 changelog**

Anthropic's changelog for Claude Code 2.1.281 includes entries for several of the places where people reach Claude Code. This briefing groups them by surface.

**VS Code and JetBrains.** Auto mode, which uses a permission classifier, can fall back to billed classifier requests. The editor panels used to report this with a warning line that offered no way to respond. They gained a Continue/Stop prompt in its place.

**Claude Code on the web.** Cloud sessions gained a Fast mode switch in the composer's model menu. Two conditions must both hold for it to appear: the user's plan includes fast mode, and the selected model supports it.

**Claude Tag in Slack.** After someone presses Stop, a short line is added to the Slack thread. It names the person who stopped Claude's response and says to mention @Claude to continue. The routine list, which covers scheduled tasks, also became narrower by default: when asked in a thread, Claude lists that thread's own scheduled tasks, where it had listed every routine in the channel.

**Remote Control.** The options in the Remote Control confirmation are briefly inactive again once the terminal window regains focus, which keeps a key pressed during the switch back from answering it. Attachment downloads were changed to reuse connections and to skip any file that the session has already downloaded.